**Test setup** verifies a customer-owned Amazon S3 bucket for Enterprise Frontier Safeguards (beta), and a pass doesn't guarantee later acceptance. Anthropic repeats the same checks the first time you pick that bucket for a workspace and save in the Claude Console. A refusal then might have either of two reasons. Something may have changed since the pass: a bucket setting, the bucket's KMS key, an IAM role, or an AWS organization policy. Alternatively, another Anthropic organization has used part of the setup or, for buckets whose roles have fixed names, the same AWS account.